**Questions and answers: parallel tool calls in Claude**

*Do I have to ask Claude to call tools in parallel?*
No. Claude's latest models already issue independent tool calls side by side. During research they launch several speculative searches together, they read multiple files at once to build context faster, and they run bash commands in parallel. The bash case carries a cost, because simultaneous commands can bottleneck system performance.

*If it already happens, why prompt for it?*
The unprompted success rate is high, and an explicit instruction can lift it to about 100 percent. Anthropic's sample wraps the instruction in `<use_parallel_tool_calls>` tags and sets three rules. Calls with no dependencies between them go out together, so reading 3 files means 3 tool calls at the same time. A call whose parameters depend on an earlier call's result waits and runs sequentially. Claude never fills a tool call with placeholders or guessed parameters.

*Can I turn the behavior down?*
Yes, the same steerability works in the other direction. This one line reduces parallel execution:

```text
Execute operations sequentially with brief pauses between each step to ensure stability.
```

*Does it matter where the parallel-calls instruction goes?*
For Claude Fable 5.1 in long agent loops, it does. An agent loop is the cycle in which Claude requests tools, your application returns the results, and Claude continues. On that model, send the instruction as a turn-scoped system message after each round of tool results.

*Which direction should I pick?*
Choose the maximizing prompt when speed and efficiency matter, such as gathering many files or searches. Choose the sequential prompt when stability matters more, for example when parallel bash commands are straining the machine.